# RNA and ATAC Side by Side in the MultiVI Workflow

MultiVI models RNA-seq and ATAC-seq from the same cells. In the MultiVI reference of the scvi-tools skill in Anthropic's bio-research plugin, the two modalities get different preprocessing and parallel treatment afterward.

| Stage | RNA | ATAC |
|---|---|---|
| Filtering | Cells with `min_genes=200`, genes with `min_cells=3` | Peaks with `min_cells=10` |
| Values | Counts | Binarized accessibility |
| Feature selection | 4,000 highly variable genes | The 50,000 most accessible peaks, only if there are more than 50,000 |
| Layer | `layers["counts"]` | `layers["counts"]` |
| Setup argument | `rna_layer="counts"` | `atac_layer="counts"` |
| Differential method | `differential_expression` | `differential_accessibility` |

On the RNA side, counts are stored first, and `sc.pp.highly_variable_genes` then picks genes with `n_top_genes=4000`, `flavor="seurat_v3"` and `layer="counts"`. The argument `batch_key="batch"` is added if there are multiple batches, and the data is subset to the selected genes.

ATAC peaks are filtered with scanpy's gene filter, `sc.pp.filter_genes(adata_atac, min_cells=10)`. Binarizing with `(adata_atac.X > 0).astype(np.float32)` turns each value into 0 or 1, and peaks are ranked by summed accessibility when the cap applies. The counts layer is written last.

One registration call on the combined MuData object names both layers. Its `batch_key` is optional.

```python
scvi.model.MULTIVI.setup_mudata(
    mdata,
    rna_layer="counts",
    atac_layer="counts",
    batch_key="batch",  # Optional
    modalities={
        "rna_layer": "rna",
        "batch_key": "rna",
        "atac_layer": "atac"
    }
)
```

After training, the two differential methods take the same arguments, `groupby`, `group1` and `group2`. Passing `groupby="leiden"`, `group1="0"` and `group2="1"` compares Leiden clusters 0 and 1 in gene expression or in accessibility.